**Direct applicants: one diagnostic step for an empty status**

Direct applicants for Enterprise Frontier Safeguards (EFS), meaning customers who apply to Anthropic themselves, carry no mark from your platform. Their status in `programs.efs` on the Claude API user profile can be empty until Anthropic approves them. Only one troubleshooting step fits: retrieve the individual profile again without any `user-profiles-` beta, since some leave out `programs`. If nothing appears even then, ask the customer where their application stands.